**Q: I'm new to this and haven't hooked up my ad account to anything. Does that mean Claude will only give me some cut-down version of an ad review?**

Not according to the ad-manager skill in Anthropic's Small Business plugin. When an account has no ad connector (a direct link to the ad account), the skill tells Claude not to answer like this:

```
I can't access your ad account, so I can only do a limited review.
```

Claude is instead told to present working from your exported data as the same analysis. The skill's good example opens with: "No ad connector on this account, so we'll work from your export — same analysis either way." It then explains which file to export and what you will get back.